# Design note: access control for Claude Code with Claude apps gateway

**Goal.** Give two engineering groups different model options in Claude Code, see usage in our own monitoring, and run Claude Code in CI.

**Enforcement point.** Claude apps gateway is Anthropic's self-hosted proxy between Claude Code and a model provider. Each model request from Claude Code goes to the gateway. It authenticates the developer, applies our access and budget rules, and passes the request to the provider under the organization's credential.

**Identity.** Developers run `/login` and authenticate with our corporate identity provider (IdP). The gateway uses IdP groups to enforce model access and managed settings, so the two engineering groups map to two IdP groups.

**Model choice.** Selecting a model is configured apart from the gateway. A developer does it with `/model` or through model environment variables. The gateway's part is to set bounds, so each group gets its own `availableModels` allowlist and chooses within it.

**Observability.** The gateway emits usage metrics over OpenTelemetry Protocol (OTLP), and these go to our own observability stack.

**CI.** We considered sending pipeline traffic through the gateway and rejected the idea. Gateway sign-in takes place in a browser as a single sign-on (SSO) step, and a developer approves it. Pipelines will point directly at the upstream provider, which for us is Amazon Bedrock.

| Client | Connects to |
|---|---|
| Developer running Claude Code | Claude apps gateway, after `/login` |
| CI pipeline | The upstream provider (Amazon Bedrock) |